**Q: We've been rewriting old turns in conversations and replaying thinking blocks across accounts and models. Our account is old, so I figured the edit check wouldn't hit us. Still true on Claude Opus 5.6 or Claude Sonnet 5.6?**

No. The history-editing check, which catches edits to earlier turns of a conversation whose thinking blocks you replay, is enforced for every account on both Claude Opus 5.6 and Claude Sonnet 5.6. Account age gives no exemption.

Thinking blocks from these two models are also limited in where they can go. They don't carry to earlier models, so falling back from Claude Opus 5.6 to Claude Opus 5.5, for example, won't bring the reasoning along. They work only in the account that produced them or in an account linked to that one.